Claude Ship and Claude Code are two Anthropic products that act at different points in development. Claude Code helps a developer write code. Claude Ship, which helps automate pull requests on GitHub, works after the pull request opens, and only in the repos where it has been turned on. Neither step forces the other on a team in that direction: using Claude Ship does not require using Claude Code.